Testing three cost levers on a Claude API workload means paying for a baseline plus a validation pass per lever, since any run that exercises the model spends real money. None of those runs should begin without explicit approval. One option is to quote the expected cost and get a yes ahead of each individual run. The alternative is to agree on one sum in advance that covers all of them, which is called a measurement budget.